# How a hillclimb `summary` changes from round to round

In hillclimb eval reporting, part of the Claude API skill's eval tooling, the optional `summary` object of `state.json` carries the top-line story of a run. The following illustrative timeline tracks it for a team improving a system prompt.

**Before any change.** The state holds no `summary` at all. The renderer, which builds `report.html`, hides optional fields that are missing, so the report renders without one.

**After round one.** The model writes `summary.narrative`, a running executive summary in markdown. The object also names a leader and the metric behind the split scores:

```json
"summary": {
  "narrative": "Round 1: v1 leads the baseline on `correct`.",
  "best_variant": "v1",
  "headline_metric": "correct"
}
```

`best_variant` is a variant id and `headline_metric` is a metric id.

**After round two.** The narrative is rewritten, as it is after every round. `train` and `val` scores are added, each a `SplitScore` computed over `correct`. The score-by-split chart is titled from `headline_metric`.

**At the end.** A `test` score, also a `SplitScore`, joins the object. It is the headline result and is shown with CI (confidence interval) bars. The narrative is finalized as a 4-part summary.

All six fields (`narrative`, `best_variant`, `headline_metric`, `test`, `val`, `train`) are optional, which is why every stage above is valid. The same rule covers reps, splits, judge explanations, attachments and CIs: each appears in the report once the state includes it.